For a wound-care device trial, each participant either succeeds or doesn't at six months. The clinical lead needs a method for comparing success rates between arms, and worries that some counts may be very small.

A yes-or-no outcome is a binary endpoint. The clinical-trial-protocol skill, published in Anthropic's anthropics/healthcare repository, specifies logistic regression for a binary primary efficacy endpoint in protocol subsection 9.4.2:

```
logit(P[success]) = Intercept + Treatment + [Covariates]
```

The protocol reports the odds ratio with a 95% confidence interval, a p-value from a Wald or likelihood ratio test, the risk difference and the relative risk. The skill also names an alternative method: a chi-square test, or Fisher's exact test if counts are below 5. That last option fits the clinical lead's concern about sparse counts. The resulting text is preliminary and does not replace professional biostatistician review.